Exposed services, vulnerabilities and misconfigurations are the kinds of findings pulled from Zscaler EASM, Zscaler's attack surface product, when the Zscaler plugin for Claude reviews an organization's external attack surface. The same review also lists organizations and runs a check for lookalike domains. Within the plugin, the skill that does this work is named `easm-review-attack-surface`.